Can an approved Anthropic program, such as the Cyber Verification Program, apply where you use Claude in a cloud? First check that the platform offers the program, because no link makes a program work on a platform that lacks it. Then check that the platform is one of these: Claude in Microsoft Foundry, Amazon Bedrock, Claude Platform on AWS, Claude Models on Google Cloud (Google managed), or Claude Models on Google Cloud (Anthropic managed). Those five are what linked cloud accounts, the cloud accounts that you've proved to Anthropic you administer, can cover.